**An MCP tunnel encrypts traffic but does not authenticate upstream**

An MCP tunnel on Claude Platform (research preview) carries encrypted traffic to your Model Context Protocol (MCP) server without authenticating to that server. This holds for Claude Managed Agents and the Messages API alike. When the upstream server requires OAuth or a bearer token, supply it as you would for any other MCP server. In the Messages API, the MCP connector offers the `authorization_token` option in `mcp_servers` for this purpose.